Fetching a chat, a file, a project, a project attachment, or a local or remote session transcript through Anthropic's Compliance API works only for Claude Enterprise data, because that is all the content endpoints serve. A developer who instead needs to see administrative events and resource events throughout the organization uses a different part of the same API. Those events are surfaced organization-wide by the Activity Feed.